**`metadata.user_id` on customer-paid Linked billing requests (Claude API, beta)**

The `metadata.user_id` field tells Anthropic which person a request comes from. It matters in Linked billing, the beta feature that bills a customer's Claude organization for your app's requests, because a customer-paid request carries the user profile ID of the customer's organization instead of an individual's profile. The value has to be an opaque ID for the person. Never put a name, an email address or a phone number in this field.